**The known-hard case**

A known-hard case is a sample request that the user already recognizes as difficult, and a Claude API effort sweep needs at least one. The sweep replays its sample at each `output_config.effort` level to compare cost and quality. Easy tasks produce the flattest curves, while higher effort earns its cost on the hard tail, the most demanding part of the workload. The hard case gives the comparison a chance to show that benefit.